To spare an MCP server from being asked for its tool list repeatedly in one conversation, let later requests reuse the list that was already fetched. Two habits achieve this on the Claude API and Claude Models on Google Cloud (Anthropic managed): return the assistant message unaltered in the history, and continue sending the beta header `mcp-client-2026-09-15` whenever a request includes a fetched list. The blocks that hold the list, and that must not be stripped, are the `mcp_tool_listing` blocks.